Amara tests a hotel booking site with Claude Code and Claude in Chrome, which lets the session work in her browser. Her connection sometimes drops for a moment, and she often has scripts return long page data. She wants to know what happens in each case.

Claude Code 2.1.319 improved both. After a brief disconnect, Claude in Chrome waits up to 6 seconds for the session's own browser to return before picking another. If Amara's browser comes back within that window, the session doesn't move to a different one.

The second change concerns `javascript_tool` output. Results of up to 60,000 characters now stay in the conversation instead of being saved to a file, so a 40,000-character dump of room listings remains in the conversation.